**Idempotency of Delete Service Account Workspace Member**

Delete Service Account Workspace Member, the Claude API endpoint at `DELETE /v1/organizations/workspaces/{workspace_id}/service_accounts/{service_account_id}`, is idempotent. If the service account's membership in the workspace was already removed, the call still returns HTTP 200 rather than an error. Sending the same delete twice therefore gives a 200 both times. Archived workspaces are treated differently and return 400.